**Nesting Anthropic TypeScript SDK spans under your own spans**

*I registered an OpenTelemetry tracer provider and assumed that was the whole setup. I also want the Anthropic TypeScript SDK's spans to appear as children of the spans my service creates. Is there another piece?*

There is: a context manager. The tracer provider gets the SDK producing spans, and the context manager is what lets those SDK spans nest under yours. Register `AsyncLocalStorageContextManager`, from `@opentelemetry/context-async-hooks`, through the `context` object exported by `@opentelemetry/api`:

```typescript
import { context } from "@opentelemetry/api";
import { AsyncLocalStorageContextManager } from "@opentelemetry/context-async-hooks";

context.setGlobalContextManager(new AsyncLocalStorageContextManager());
```

Put this next to your `trace.setGlobalTracerProvider(provider)` call. Then make the Claude call, for example `client.messages.create`, from inside one of your own active spans, so that your span contains the SDK span.